A memory store gives the Slack × Claude Managed Agents quickstart (anthropics/claude-quickstarts) cross-session persistence. Setup starts by adding `memory_stores/<name>.yaml` and applying it with the `ant` CLI's `ant apply`. The store's ID is then taken from `claude-lock.json` and used in the resource passed on `sessions.create`, with further fields elided here:

```
resources: [{type: "memory_store", ...}]
```